Changing the data tables in an n8n instance from Claude can mean working on a table, a column or the rows. New rows go in with `add_data_table_rows`. Columns are added with `add_data_table_column`, removed with `delete_data_table_column` and renamed with `rename_data_table_column`. At the table level, `search_data_tables` finds tables, `create_data_table` makes one and `rename_data_table` changes its name. These seven tools are supplied by the n8n plugin in the Claude marketplace.